# Where skills from an MCP server load

An MCP server can give Claude skills as well as tools. The feature is called Skills over MCP, and it runs on the MCP Skills extension, identified as `io.modelcontextprotocol/skills`. Whether a served skill reaches a user depends on the app that the user works in.

**Claude Code** loads served skills in its supported setups, and the minimum version depends on how the server was added. A connector added on claude.ai needs Claude Code v2.1.347 or later before its skills load. For any other server, v2.1.331 or later is enough.

**Chats in Claude** take skills from connectors. This works on the web, in the desktop app and in the mobile apps, on the Pro, Max, Ultra, Team and Enterprise plans. For members who sign in on a Team or Enterprise plan, the organization has to turn skills on before Claude can load any. Anthropic keeps skills off for some connectors, and Claude can ask the user before it loads a skill.

Some chats load no skills from MCP servers. The first group is chats outside the unified Claude experience, which combines chat and Cowork. An account lacks that experience if its message box offers a choice of **Chat** or **Cowork**. The second group is chats without a supported model, along with most chats that have **Auto** selected in the model picker. The third is chats in an organization with a compliance setting such as HIPAA.